**SEP-2260's GitHub scan**

SEP-2260 (2026-02-16) reported that its rule aligned with existing practice in the Model Context Protocol (MCP) ecosystem. A scan of GitHub found that all existing implementations already sent server requests such as sampling and elicitation only in association with client requests. The single exception was a repository owned by the SEP author, which contained a contrived scenario.